A regional ticketing company has an aging certificate template set to 1024-bit RSA keys. A developer wants to reuse it for both the signing authority and the proxy of a new tunnel.

The template is too weak for MCP tunnels on Claude Platform (research preview). When certificates come from one's own PKI, the CA certificate and the server certificate share the same minimums:

- The key is RSA 2048-bit or larger, or ECDSA P-256 or larger.
- The signature is SHA-256 or stronger.
- The certificate is within its validity period.

Both certificates need checking, as each has to meet these rules separately. The developer can raise the template to RSA 2048-bit or switch to ECDSA P-256, confirm the signature algorithm, and track both expiry dates. Mixing key types is workable: the tunnel's setup component itself pairs an ECDSA P-256 CA with an RSA 4096-bit server certificate.